**Before and after: what a two-field override does to an agent's configuration**

Consider a code-documentation agent in Claude Managed Agents. Its stored configuration has a system prompt, tools, MCP servers, skills, and a `model` object that sets `effort` and pins `inference_geo`. A developer wants to see one run on `claude-opus-5-6` with no system prompt. The change concerns a single session and should not version the agent, so `agent_with_overrides` fits better than an agent update. It is the third form of the `agent` parameter, next to the string ID and the `{"type": "agent"}` object.

```python
session = client.beta.sessions.create(
    agent={
        "type": "agent_with_overrides",
        "id": agent.id,
        "model": "claude-opus-5-6",
        "system": None,
    },
    environment_id=environment_id,
)
```

Besides `type` and `id`, the object in this Python SDK call may carry an optional `version` and any of `model`, `system`, `tools`, `mcp_servers` and `skills`. The result of this particular request is as follows.

| Setting | Stored on the agent | In the session |
|---|---|---|
| Version | several exist | latest, because `version` is absent |
| Model | the agent's model | `claude-opus-5-6` |
| System prompt | set | cleared |
| `tools`, `mcp_servers`, `skills` | set | inherited |
| `effort` | set | default level of `claude-opus-5-6` |
| `inference_geo` | pinned | pin cleared; workspace default geo |

The last two rows change although the request never names them. A `model` override replaces the agent's entire `model` object, so `effort` and `inference_geo` survive only when restated inside the override's `model` object.